**SEP-2571 and the MCP Filesystems Working Group**

SEP-2571, titled Resource Submission for Agent Coordination, is a Model Context Protocol (MCP) proposal for two methods, `resources/create` and `resources/delete`. Because it already covers create and delete, the MCP Filesystems Working Group's first act is to take the proposal up with its author. Create and delete are among the write operations that the group has in scope for MCP Resources.